While writing tests for a law firm's account-recovery tool, a developer has to mock the reply to a forced logout and guesses at a field such as a signed-out flag. The tool also passes an email address in the path.

Both guesses miss. The Admin API's beta `POST /v1/organizations/users/{user_id}/sign_out` identifies a Claude Enterprise (claude.ai) member by `id`, the value that `GET /v1/organizations/users` returns. Success is a 200 carrying the ordinary member object, with the role and other fields unchanged:

```json
{
  "type": "user",
  "id": "user_01AbCdEfGhIjKlMnOpQrSt",
  "email": "jane@example.com",
  "name": "Jane Smith",
  "role": "user",
  "added_at": "2026-06-12T09:14:03Z"
}
```

The tool should first resolve the address to an `id` through the list endpoint (scope `read:members`), then send the sign-out (scope `write:members`, header `anthropic-beta: admin-user-sign-out-2026-10-08`). The test checks for status 200 and that object.